**Q: Local MCP servers in Claude Desktop: covered by label blocking or not?**

They aren't covered. Sensitivity label blocking, the Enterprise plan beta that keeps Claude from content with chosen Microsoft Purview labels, doesn't apply to local Model Context Protocol (MCP) servers or desktop extensions that people add themselves in Claude Desktop.

You can stop them for people signed in to your organization. Go to Organization settings > Plugins > Connectors (beta), turn off "Allow local MCP servers," and choose "Block all desktop extensions." A policy on the computer can override these settings, so they may not decide the outcome on every machine.